**`deploymentMode` in a Claude Desktop managed profile**

`deploymentMode` keeps a Claude Desktop device on its managed profile. Use the value `3p` in a profile that says what the app connects to, and `1p` in a profile that leaves the device on standard Claude Desktop. With either value the app ignores the Enterprise Admin Console, and a device that had already moved to the console's configuration leaves it at the next launch. Versions of Claude Desktop before 4.16336.0 need `disableDeploymentModeChooser` as well.